# Decision guide: which span records my Claude tool call?

Claude's OpenTelemetry tracing has two sources of spans. SDK spans are emitted inside your process and leave through your own exporter. API spans are emitted on Anthropic's side, are available on the Claude API only, and reach your backend through a destination registered in the Console. Both are in beta, so names and attributes can change between versions. To find a tool call, ask who defined the tool and who ran it.

| The tool is | It was run by | Look for | Source |
|---|---|---|---|
| One you defined | An SDK tool runner | `anthropic.custom_tool_use <name>` | SDK spans only |
| From an MCP (Model Context Protocol) server | The SDK's MCP helpers or the Claude API's MCP connector | `anthropic.mcp_tool_use <name>` | Whichever side ran it |
| A server tool such as `web_search`, or a Managed Agents prebuilt toolset tool such as `bash` | The Claude API | `anthropic.tool_use <name>` | API spans only |

**Your own function.** In the Python SDK, `client.beta.messages.tool_runner()` keeps alternating between Claude and your tools until no further tool is requested. Each execution gets a span alongside spans for the loop and for each request, which lets you count round trips and locate slow steps. Failures are visible here too: when the function raises, its span has status ERROR and `error.type=tool_error`. The loop does not stop, and the error text becomes the tool result.

**A tool that the API runs.** Your exporter never sees `anthropic.tool_use` spans, because they do not pass through your process. Their position depends on the product. For a Messages API request, the span sits under that request's SERVER span. In a Managed Agents session, where the agent loop runs on Anthropic's infrastructure, it sits under the turn span.